When the spreadsheet is finished and the investment committee needs a written recommendation, the user can continue the same conversation with Claude. Claude Academy's example follow-up reads: "Take the key insights from this model and create an investment memo. Use our standard IC template from Drive. Structure it with these sections: Deal Overview, Investment Thesis, Returns Summary, Key Risks, Recommendation." The result is the IC memo, a narrative account of the deal's returns, risks and rationale.